A reusable search plugin for online course catalogs lets each school paste in its own key, while the server address is fixed in the code as `ai.mongodb.com`. The plugin's author asks whether that single address suits every key a customer might bring.

It suits most, with one exception. The plugin requests embeddings, which are numerical representations of text for matching by meaning, from Voyage AI. Claude Platform's embeddings guide covers that provider because Anthropic has no embedding model. Model API keys created in MongoDB Atlas work with the host `ai.mongodb.com`, as in `https://ai.mongodb.com/v1/embeddings`. A key scoped to a geography does not follow that rule: it uses that geography's endpoint.

The author should therefore make the address configurable, with `ai.mongodb.com` as the default. A customer whose key came from the Voyage AI platform instead of Atlas is a separate case, covered by MongoDB's guide to migrating to the Atlas Embedding and Reranking API.